**Avoiding silent failures when starting a browser video session**

Silent failures are what a developer gets from calling Zoom's browser video methods out of order, according to the Zoom plugin's video-sdk/web skill in Anthropic's knowledge-work-plugins repository. A client has to exist before it is initialized, initialization precedes joining, the stream is fetched only once the join is done, and video and audio start last. These five calls make up the strict lifecycle of the Zoom Video SDK for Web.

```javascript
const client = ZoomVideo.createClient();
await client.init('en-US', 'Global', options);
await client.join(topic, signature, userName, password);
const stream = client.getMediaStream();
await stream.startVideo();
await stream.startAudio();
```